**Valid entry shapes in Allowed link URIs**

The **Allowed link URIs** field of a Claude Connectors Directory listing, which names the destinations an MCP App can open without the confirmation modal, accepts two entry shapes: an HTTPS origin such as `https://docs.example.com`, or a custom URI scheme such as `example-app`. Anything else is ignored. That covers bare hostnames such as `example.com`, origins that begin with `http://`, and malformed values.